**Accepted by the API, yet better left out**

Some histories pass validation and still cause trouble. With async tools on the Claude API, Claude may end its turn during a running call and return no content blocks at all. A loop that appends this to `messages` and then adds the slow tool's output gets a valid request, but Claude might call the `wait` tool and leave the output unreported. The fix is to test each response before storing it and omit any empty response.